**I'm new to Claude Code and I rely on a screen reader. Is there something I can put in the settings to get the plain-text interface?**

There is. Add the key `axScreenReader` with the value `true` to your Claude Code settings:

```
"axScreenReader": true
```

This turns on screen reader mode, which renders the Claude Code interface as plain text so that you can follow what Claude is doing without a terminal layout in the way. Because the mode is opt-in, it needs one explicit switch. The setting is one such switch, and the other two are the command `claude --ax-screen-reader` and the environment variable `CLAUDE_AX_SCREEN_READER=1`.